**Manifest descriptions max out at 500 characters, so I sized my database column to match. Why did an insert just fail?**

The 500-character cap applies to the manifest you upload, and the value you read back isn't bound by it. In the Claude Enterprise Plugins API, a plugin's `description` can be taken from one of its skills, using that skill's full `description` in place of the manifest's. When that happens the text may run past 500 characters.

The returned text can also differ from what `.claude-plugin/plugin.json` says in the version's downloaded files, so a mismatch between the two is possible. Widen the column, and make it nullable, since `description` is `null` when none is declared.